**Preparing a help desk for blocked Claude for Government users**

Help desk staff may be asked by a blocked user which Claude for Government tenants work on the agency's network, and the user's error will not contain the answer. To spare staff from inspecting the proxy appliance, store a record of the allowed tenant IDs next to the proxy configuration. The record is needed because refusals from a tenant restriction, the allowlist sent in the `Anthropic-Allowed-Tenant-Ids` header, do not disclose the permitted tenants.